The product lead at a support-chatbot vendor plans to let customers keep Claude safety data in their own storage. Before the plan goes on the roadmap, the vendor's counsel asks how mature the capability is and which contract governs it.

On Claude Platform, the capability is Enterprise Frontier Safeguards (EFS), which places an eligible customer's safety data in a bucket that the vendor or the customer holds. Offering EFS to your customers has beta status. It is made available under the agreement your company has with Anthropic, for example the Commercial Terms of Service (https://www.anthropic.com/legal/commercial-terms) and the Service Specific Terms (https://www.anthropic.com/legal/service-specific-terms). The product lead should label the roadmap item as depending on a beta and send counsel the company's agreement with Anthropic, such as those two documents.